All arithmetic behind the Operations page of the morning-plant-pulse skill happens in one place, so the code that builds the page is left with two jobs: selecting values and formatting them. The input is a folder of plant exports, either CSV or XLSX laid out with one table on each sheet, and files are identified from their headers. One run per pulse produces every printed figure. In Anthropic's Claude for Manufacturing plugin, the script that does this is `scripts/pulse_compute.py`, written in Python with nothing beyond the standard library.